To detect the message stop event while reading a Claude API stream in C#, a developer might guess at `TryPickMessageStop`, but the SDK offers no method by that name. The TryPick methods of `RawMessageStreamEvent`, the type of each event from `client.Messages.CreateStreaming`, omit the `Message`/`Raw` prefix. The correct call for that event is `TryPickStop`.